**Q: I'm filling in a feature matrix for Claude Platform and have a HIPAA column. What goes in the row for the Messages API?**

Put "Eligible". The Messages API, Anthropic's interface for direct prompting of Claude models, is eligible for HIPAA readiness, and the applicable endpoint is `/v1/messages`.

If your matrix also has a zero data retention (ZDR) column, keep the two cells distinct, because their wording differs. The HIPAA status is simply "Eligible", with no further details attached to it. The ZDR status is "Eligible (restrictions apply to Covered Models)", and it describes standard API calls for generating Claude responses.